`claude-opus-5-6`, `claude-opus-5-5`, `claude-opus-5`, `claude-mythos-5` and `claude-fable-5` have equal reach as advisors in the Claude API's advisor tool (beta). Each can give guidance to every listed executor, the model doing the task, apart from four: Claude Fable 5.1, Mythos 5.1, Fable 5.2 and Mythos 5.2. Version order within the group does not restrict pairing, so Claude Opus 5 is a valid advisor even for a Claude Opus 5.6 executor. Claude Opus 5.6 is a Covered Model, so advising with it requires 30-day data retention unless the organization qualifies for zero data retention; Claude Opus 5.5 is not a Covered Model.